A web agency's project manager inherited a Neon account full of client work and wants to know whether Claude could list what exists, set up something new for an incoming client, and clear out leftovers.

The tool list of the Neon connector for Claude shows names for each of those areas. Four deal with projects: create_project, delete_project, describe_project and list_projects. For branches there are create_branch, delete_branch, describe_branch and list_branch_computes. The list also includes list_organizations and get_connection_string. The manager doesn't have to call these by name, because the connector works through natural language commands; a request such as "show me my Neon projects" is the form it expects. Since the set includes two delete tools, the listing's advice matters here: always review and authorize actions before execution.